A librarian-turned-developer, Joaquín, is making a settings form for the page-retrieval tool in his reference assistant. He copied field names from old snippets and isn't sure which ones are real.

His tool is the web fetch definition `BetaWebFetchTool20250910` in the beta Messages API (`POST /v1/messages`), with `type: "web_fetch_20250910"` and `name: "web_fetch"`. Everything else is optional: `allowed_callers`, `allowed_domains`, `blocked_domains`, `cache_control`, `citations`, `defer_loading`, `max_content_tokens`, `max_uses`, `strict` and `url_sources`. The two domain fields are arrays of strings, the two `max_` fields are numbers, and `citations` is an object with an `enabled` boolean rather than a plain true or false.

```json
{
  "type": "web_fetch_20250910",
  "name": "web_fetch",
  "allowed_domains": ["example.org"],
  "citations": {"enabled": true},
  "max_uses": 3
}
```

Web fetch versions such as `BetaWebFetchTool20260209` are separate objects from this one.